**Q: I administer Claude Enterprise for my organization. Should I be filling in the research preview request to get MCP tunnels for our members?**

That request is for a different product. In Claude Enterprise, you get access to MCP tunnels by asking your Anthropic account team. These tunnels are for your organization's members who work in claude.ai, and they give Claude a path to a Model Context Protocol (MCP) server inside your private network.

The research preview applies to Claude Platform, meaning apps and agents built with the Messages API or Managed Agents. You would need it only if you also wanted the server there, in which case you get access and set up a tunnel for each product.